Once Claude Code has unloaded its non-built-in mods (plugins that run code inside Claude Code) because the mod worker thread crashed three times, they remain off until the user acts. That applies to an organization's policy mod as much as to a mod the user installed, so its checks and audit hooks are absent in the meantime. Starting a new session ends that state. To end it without leaving the current session, the user runs the `/reload-plugins` command.